Viewing several cell type proportion maps side by side after DestVI deconvolution, which estimates each cell type's share per spot, calls for a grid of axes and a loop. The Bio-Research plugin's scvi-tools skill (anthropics/knowledge-work-plugins) uses four example types, `T_cell`, `Tumor`, `Fibroblast` and `Macrophage`, and creates four panels with matplotlib's `plt.subplots(2, 2, figsize=(12, 12))`. Every cell type is paired with an axis and colored by its `prop_{ct}` column through squidpy's `sq.pl.spatial_scatter`.

```python
import matplotlib.pyplot as plt
import squidpy as sq

cell_types = ['T_cell', 'Tumor', 'Fibroblast', 'Macrophage']
fig, axes = plt.subplots(2, 2, figsize=(12, 12))
for ax, ct in zip(axes.flat, cell_types):
    sq.pl.spatial_scatter(adata_spatial, color=f'prop_{ct}', ax=ax, title=ct, show=False)
plt.tight_layout()
```